A contracts manager is setting up Anthropic's corporate-legal plugin. She isn't an attorney, though she can call the company's outside counsel, and she is unsure how to describe herself during setup.

Part 0 of the plugin's cold-start interview, the short opening block before any corporate specifics, asks who will use the plugin day to day and gives three options:

1. A lawyer or legal professional: an attorney, a paralegal, or legal ops working under attorney oversight.
2. A non-lawyer with attorney access: a founder, business lead, contracts manager, HR or procurement person who has an in-house or outside attorney to consult.
3. A non-lawyer without regular attorney access, who is handling matters alone.

The second option describes her. The Part 0 questions shape how the plugin works, not what it can do.